A documentation repository that Kenji looks after holds only Markdown, and he wants Claude Code to stick to reading and editing files there. So far he has been repeating "please don't use Bash" in his prompts.

A Claude Code mod can refuse every Bash tool call instead. A hook, which is a function that runs on a named event, listens on `tool.call` with a filter for the Bash tool and returns a `deny` message:

```javascript
on('tool.call', { tool: 'Bash' }, async () => {
  return { deny: 'Bash is turned off in this project. Use the file tools.' }
})
```

The hook never calls `next`, the function that passes the event onward, so the command doesn't run and Claude reads the `deny` text. This covers the Bash tool only. Claude can also run shell commands through the Monitor tool, and through the PowerShell tool on Windows or where it is turned on.